**Locating a finished spreadsheet from a Claude Managed Agents session**

Say an agent was asked to build a spreadsheet, and the application now has to find it. Artifacts from a Claude Managed Agents session land in `/mnt/session/outputs/`, so that directory is where the spreadsheet ends up. From client code, the way to look up those outputs is to list files using the session's ID, which `files.list` accepts as `scope_id`:

```
files.list({scope_id: session.id, ...})
```

The trailing `...` is a placeholder for further arguments.